**Q: Zoom access token in the plugin's Node example: which endpoint and what credentials?**

The Node.js example in the REST + webhooks chaining guide of the partner-built Zoom plugin (Anthropic's knowledge-work-plugins repository) POSTs to `https://zoom.us/oauth/token`. Two query parameters go in the URL: `grant_type=account_credentials` and `account_id`, read from the `ZOOM_ACCOUNT_ID` environment variable. The client credentials travel in an `Authorization: Basic` header whose value is the base64 encoding of `ZOOM_CLIENT_ID:ZOOM_CLIENT_SECRET`.

```js
const params = new URLSearchParams({
  grant_type: 'account_credentials',
  account_id: process.env.ZOOM_ACCOUNT_ID,
});

const basic = Buffer.from(`${process.env.ZOOM_CLIENT_ID}:${process.env.ZOOM_CLIENT_SECRET}`).toString('base64');
const res = await fetch(`https://zoom.us/oauth/token?${params}`, {
  method: 'POST',
  headers: { Authorization: `Basic ${basic}` },
});
```

If the response is not OK, the example throws an error of the form `token_exchange_failed:` followed by the HTTP status.